`sc.pp.highly_variable_genes` is the call that the scvi-tools skill in Anthropic's bio-research plugin uses to select highly variable genes (HVGs). The skill says to use 2000-4000 of them. Its example picks 2000 from the `counts` layer with the `seurat_v3` flavor and a batch key, then subsets the data to those genes:

```python
sc.pp.highly_variable_genes(adata, n_top_genes=2000, batch_key="batch", layer="counts", flavor="seurat_v3")
adata = adata[:, adata.var['highly_variable']].copy()
```